**I'm fairly new to Claude Code. When did it become possible to have agents working while I carry on with something else?**

Background agent support arrived in Claude Code 2.0.60. Since that release, agents can run in the background while you keep working. Two other additions came with the same version. One was a command-line flag, `--disable-slash-commands`, which turns off every slash command (the commands typed with a leading `/`, such as `/usage`):

```bash
claude --disable-slash-commands
```

The other affected git history: 2.0.60 added the model name to the "Co-Authored-By" text in commit messages.